**Install command for math-olympiad?**

Run this in Claude Code:

```
/plugin install math-olympiad@claude-plugins-official
```

The part before the `@` is the plugin's name, math-olympiad, and the part after it is the marketplace it comes from, `claude-plugins-official`, which is Anthropic's marketplace for Claude Code. The plugin is a competition math solver with adversarial verification. The marketplace repository's README carries a general warning that applies to its plugins: make sure you trust a plugin before installing, updating or using it. After installation, a prompt such as "Solve this IMO problem: [statement]" puts it to work.